**How tool calls work in a Claude Managed Agents session with async tools**

*I keep seeing "async tools" mentioned for Managed Agents sessions. Does that change how the agent invokes its tools? And is the shell reserved for one script?*

It does affect invocation. When a Claude Managed Agents (beta) session has async tools, the agent calls its tools from scripts. The shell, where the built-in `bash` tool runs commands, isn't tied to a single script either: several scripts can use it. Both behaviors are described for sessions with async tools, so check whether your session has them before reasoning about it this way.